Lucía, a backend engineer, is scripting the setup of a new tool connection in Claude Code. She leaves out any option for where it should be stored and wonders where it will end up, and which places she is allowed to choose.

`claude mcp add` and `claude mcp add-json` register an MCP server in a scope, chosen with the `--scope` flag. The scopes these commands can write to are `local`, `user`, and `project`. When `--scope` is omitted, the command uses `local`, so Lucía's script would put the server there. Passing `--scope project` or `--scope user` picks one of the others; the `project` scope uses the `.mcp.json` file in the current directory.

A fourth scope, `managed`, exists but isn't writable from these commands. Passing `--scope managed` fails with "Cannot add MCP server to scope: managed".